Claude Code in the Claude Desktop app can respond to new review comments on your pull request when the session is local, SSH, or WSL. Two conditions apply to the commenter: it must be someone other than you, and it must either be a GitHub App or have push access to the repository. The same setting makes Claude work on CI checks that fail. It is called **Auto-fix**.